Two problems stay hidden from the analyzer that chooses each round's change in `/claude-api hillclimb`, the loop that tunes a Claude-powered app against a fixed eval. Failures may be scattered over many buckets of one or two cases each, known as the long tail. Grading may be off for one feature so that it never moves, known as mid-run grader drift. Both come to light when a stalled loop spends a round sorting its remaining failures by root cause, the practice called categorization.